A novelist has abandoned three earlier versions of his plot, and he begins each new Claude conversation by typing a reminder not to look back at the old drafts. A setting replaces that habit. Claude's chat search, the paid-plan feature that finds details in previous conversations, can be switched off.

He goes to Settings > Your Claude (or Settings > Memory in the older Settings layout) and turns off the toggle next to **Search and reference chats**. Claude then stops searching his past chats. The toggle has a second effect worth knowing before he flips it: the same setting also controls whether Claude Duet, a research preview for Pro, Max, and Ultra plans, can search his past chats.